**Redirecting one member of a Claude Code agent team**

Giving a single teammate extra instructions, asking it a follow-up question, or changing its approach does not require going through the lead, because every teammate is its own complete session. With agent teams turned on (experimental, `CLAUDE_CODE_EXPERIMENTAL_AGENT_TEAMS=1`) and teammates in split panes, you move to the teammate's pane and interact there. When teammates run in-process in your main terminal, the tool is the agent panel: the up and down arrows pick a teammate, Enter opens its session so you can type a message, and `x` stops it. Ctrl+T shows or hides the task list in that mode.